**Telling apart the Upbound plugin, the upbound-hub skill and Upbound Hub**

Three similar names appear in the Claude marketplace listing for the Upbound plugin, and each refers to a different thing. All three relate to the Upbound Platform.

| Name | What it is | What the listing says about it |
|---|---|---|
| Upbound | A plugin in the Claude marketplace | It provides skills for working with the Upbound Platform |
| `upbound-hub` | A skill included in the plugin | It is used to query and mutate Upbound Hub |
| Upbound Hub | An API | The skill's description calls it the central API for an Upbound Platform deployment |

The plugin and the Hub are each described with a list, and the two lists overlap without being identical.

For the plugin, the listing names five areas of coverage: control planes, spaces, realms, packages, and fleet-wide resource queries.

For the Hub, the `upbound-hub` description says that it gives one cross-fleet view, and that this view takes in control planes, spaces, realms, types, packages, resources and identity providers. Types and identity providers appear in this second list but are not named in the plugin's one-line summary.

A reader who wants to know which part does what can follow the chain in order. Upbound is the plugin that a user adds to Claude, `upbound-hub` is the skill that comes with it, and Upbound Hub is the API that the skill queries or mutates.